Priya set up twelve Ubuntu machines in a test facility months ago. She runs `apt` upgrades on them regularly, yet Claude Desktop still shows the version she first installed, and she suspects a broken mirror.

The mirror isn't the cause. Her machines run the offline package of Claude Desktop on third-party (3P), the Linux `.deb` for networks that can't reach `downloads.claude.ai`. That package doesn't add Anthropic's apt repository, so the administrator delivers each new version. Priya has two ways to do it:

1. **Repeat the offline install steps.** She downloads the new `.deb` and its signature on a connected computer, checks the signature with `gpg`, copies the file to each device, and runs `sudo apt install ./claude-desktop-offline.deb`.
2. **Serve the package from her own apt repository.** She adds each checked `.deb` to a repository that she signs, and the devices install it from there.